For big migrations, Mei has several Claude teammates working together in Claude Code, each in its own split pane so she can watch them. She turned on scripted tool calls and saw that the teammates still make their calls one at a time.

Two features meet here: agent teams, which give a session teammates, and Code Mode, the experimental feature in which Claude writes JavaScript that makes several tool calls in one step. Using Code Mode with agent teams on requires Claude Code v2.1.326 or later, which Mei confirms with `claude --version`. The display mode then decides what teammates get. In the default in-process display mode, teammates run in Code Mode. In split panes, they start without it. Mei's pane layout explains what she saw, and going back to the in-process display mode puts her teammates in Code Mode.